The `session.status_*` family of Claude Managed Agents webhooks has four members:

- `session.status_run_started` fires on every transition to `running`.
- `session.status_idled` fires when the agent awaits input or the session has paused at its budget. With async tools, it might not fire for a call that waits on you.
- `session.status_rescheduled` fires when a transient error occurred and the session is retrying automatically.
- `session.status_terminated` fires when the session ended, on completion or on error.